Before a board meeting, a chief financial officer asks what she will actually receive from a cash-flow-based valuation. A single number is not enough, because the directors will want to open the calculations in a spreadsheet.

The `creating-financial-models` skill, a custom skill for Claude in Anthropic's claude-cookbooks repository, lists six parts in the output of its discounted cash flow (DCF) model. These are complete financial projections, free cash flow calculations, the terminal value computation, a summary of enterprise and equity value, the valuation multiples that the result implies, and an Excel workbook with the full model.

The workbook answers the directors' request for a spreadsheet, since it holds the whole model. The summary gives the headline values, and the projections, free cash flows and terminal value computation show the steps that lead to them.